**Same code, new secret: that's all a move off a legacy Claude workspace key takes, I thought. A reviewer says my organization-scoped key needs a code change too. Who's right?**

Your reviewer is. With a key scoped to the organization, each Claude API request must name a workspace in the `anthropic-workspace-id` header, or the API returns a 400 `invalid_request_error`. The Python SDK can set it once for every request from a client:

```python
workspace_client = Anthropic(
    default_headers={"anthropic-workspace-id": "wrkspc_01AbCdEfGhJkLmNpQrStUvWx"},
)
```

Substitute your own workspace ID, found in the **ID** column of the Workspaces page in the Claude Console. Admin API requests refuse this header, so leave it out of those. A replacement key scoped to one workspace can omit it.